**Q: Which skills come with the Microsoft Docs plugin for Claude?**

Three skills are included: `microsoft-docs`, `microsoft-code-reference` and `microsoft-skill-creator`. Each has its own job. The `microsoft-docs` skill guides documentation lookups, `microsoft-code-reference` validates SDK code against official API references and working examples, and `microsoft-skill-creator` helps build custom knowledge packages for specific Microsoft technologies. These skills come alongside the plugin's three core tools, which handle semantic documentation search, full-page fetching and code sample search. The plugin itself connects Claude to Microsoft's official documentation on learn.microsoft.com.